# Where Zoom API Requests Go: Versions, Regions and the Global Default

The Zoom Plugin is a partner-built Claude plugin in Anthropic's knowledge-work-plugins GitHub repository. It exists to help plan, build and debug Zoom integrations. Its rest-api skill contains a reference called API Architecture, which covers base URLs, regional routing, identifiers, time formats and request conventions for the Zoom REST API.

According to that reference, every REST request travels over HTTPS and carries the version `/v2` in its path. GraphQL does not share that version and has its own endpoint:

```
https://api.zoom.us/v2/
https://api.zoom.us/v3/graphql
```

Regional routing starts with the OAuth token response, which includes a field named `api_url` that indicates the user's data region:

```json
{
  "access_token": "eyJ...",
  "api_url": "https://api-eu.zoom.us"
}
```

Appending `/v2/` to that value produces the regional base URL, which is meant for data residency compliance. The reference lists these hosts, each of which becomes a base URL once `/v2` is added:

| Region | API URL |
|---|---|
| Global (default) | `https://api.zoom.us` |
| Australia | `https://api-au.zoom.us` |
| Canada | `https://api-ca.zoom.us` |
| European Union | `https://api-eu.zoom.us` |
| India | `https://api-in.zoom.us` |
| Saudi Arabia | `https://api-sa.zoom.us` |
| Singapore | `https://api-sg.zoom.us` |
| United Kingdom | `https://api-uk.zoom.us` |
| United States | `https://api-us.zoom.us` |
| Vanity account | `https://{vanity}.zoom.us` |

A regional host is never a technical requirement. The reference marks as important that the global URL `https://api.zoom.us` always works, whatever the user's region, and that regional URLs serve compliance only.